Rows of customers, amounts and days overdue appear on pages built by Anthropic's Small Business plugin with thin hairline dividers between them, in place of a heavy grid. Numeric cells carry `class="num"`, as in `<td class="num">14</td>`, and their values align to the right in the `--font-mono` typeface. Width is managed by enclosing the whole `<table>` in a `<div class="table-scroll">` wrapper. These rules describe the table component in the plugin's shared guide, `small-business/shared/artifact-style.md`.